**Q: Which jurisdiction does the entity-compliance tracker use when it calculates a deadline, and when might its answer be off?**

The entity-compliance skill in Anthropic's corporate-legal plugin computes deadlines against the state or country of formation or qualification recorded for each entity. Filing rules, due-date mechanics and fee structures vary materially by jurisdiction, so the result depends on that record being accurate. If an entity's actual footprint differs from what is in the plugin's `CLAUDE.md` practice profile, the output may not apply as written. The skill names four such cases: undisclosed foreign qualification, dissolved entities, jurisdictional re-domestication, and international filings managed by a local agent. In those situations it says to confirm with the registered agent or local counsel for that jurisdiction.